**Q: My understanding is that Impel ranked its Claude agent ideas once, picked the winners and has been working down a fixed list since. Correct?**

No, the ranking is revisited monthly. At Impel, a vertical AI company for automotive dealers and OEMs, leadership re-scores the portfolio of Claude agent opportunities each month against whatever new problems the company is seeing, according to Anthropic's customer story. The portfolio began as close to 100 agent candidates, which leadership culled to fewer than 40 and mapped to six root-cause problem clusters. Each cluster was scored on impact and build complexity, then placed in a fund-now, back-half or next-year bucket. The team's stated aim is an agent for every job, department, role, and process.